**A silent sign-in failure caused by a response header**

Noor runs the login service for a software company's internal tools. Testers click approve on her consent page, see no error, and later get "Sign-in for `<server-name>` timed out." in Claude Desktop on 3P (third-party). Browser policies have been checked and allow the app to open.

The consent page itself can be the cause. Sign-in to a plugin's remote MCP server times out when the `claude://` link doesn't reach Claude Desktop within five minutes. If the authorization server, or a proxy in front of it, sends a `Content-Security-Policy` header whose `form-action` directive doesn't allow `claude:`, the browser can block the link without showing an error.

Noor inspects the headers on the consent page and makes sure `form-action` allows `claude:`. She checks the proxy as well as her own server, since either can send the header.